# Incident Review: The Run That Timed Out While Paused

**Product:** Claude Managed Agents (beta), with dynamic workflows, the feature that lets an agent write a program that runs many agents. One execution of that program is a workflow run.

**Summary.** A catalog cleanup run reached the session's budget in the evening and paused. Nobody raised the budget. By morning the run had ended with an `error` result of type `timeout_error`.

**What we saw.** The stream showed `workflow_run.status_idle`. A pause at the budget sends that event, but the event gives no reason for the pause, so our alert said only "paused" and was ignored.

**What we assumed.** The team believed that a paused run waits indefinitely. It doesn't. Every run has a lifetime limit, which the agent can set when it starts the run. The lifetime goes on passing through a pause, and time spent waiting on our client counts as well.

**What would have resumed it.** Raising or removing the budget, provided that no interrupt had also paused the run. A run that resumes from a budget pause sends `workflow_run.status_running`, the same event that marks the start of its work.

**Follow-ups.**

1. Alert on `workflow_run.status_idle` and check the budget. This alert can miss interrupts: a pause after an interrupt might not send the event, and a resume after one might not send `workflow_run.status_running`.
2. Route the four error types separately:
   - `timeout_error`: the lifetime limit was reached.
   - `thread_limit_error`: the run exceeded the limit on agents that a workflow starts.
   - `program_error`: the workflow's code failed, it broke a workflow rule other than a limit, or it let a thread that failed or couldn't be created end the run.
   - `unknown_error`: the server couldn't continue, or the run exceeded another of the server's workflow limits.